When tool search is active, tools can be deferred, which leaves their full schemas out of the initial prompt. A custom tool in the TypeScript Agent SDK can avoid deferral with `alwaysLoad: true`, or it can describe its capability in one line for the deferred-tool list with `searchHint`. Behavioral hints for MCP clients go in `annotations`. All three settings live in the optional fifth argument of `tool()`, named `extras`.

```typescript
tool(
  "search",
  "Search the web",
  { query: z.string() },
  async ({ query }) => ({ content: [{ type: "text", text: `Results for: ${query}` }] }),
  { annotations: { readOnlyHint: true }, alwaysLoad: true }
);
```